The "Plaid" entry under "Connectors" in Claude on the web lets you unlink banks after your paid plan has ended and Personal Finance (beta, Pro, Max and Ultra plans, US only) no longer opens. Plaid is the network that connects Claude to your banks. Click "Customize" in the sidebar, which some accounts see as "Plugins," then click "Connectors." Open "Plaid," click the button whose label begins with "Unlink," and confirm. When "Plaid" is absent from the list, disconnect Claude at my.plaid.com or contact Support instead.